**Will my cloud account see the 400 for outdated thinking?**

Look at when the account first called Claude on that platform, counting any model. For an AWS account on Amazon Bedrock, or a Google Cloud project on Claude Models on Google Cloud (Google managed), an early start leaves both outcomes open when a thinking block fails the prefix check with `prefix_mismatch_behavior` (beta) unset: rejection or no error. A later start means the 400 error applies. This holds for Claude Haiku 5.5, Sonnet 5.5, Opus 5.5, and Fable 5.1, and "later" means on or after August 31, 2026.